**Expiry of a Claude limit reset**

A limit reset, the usage-restoring offer occasionally given to eligible Claude plans, may come with an expiry. If it goes unused, it expires on the day and time listed on the offer. When a limit reset has an expiry, Claude shows the expiry date in Settings > Usage, which is at claude.ai/settings/usage.